# Worked example: taking apart a reschedule proposal

The daily-production-report skill in Anthropic's Claude for Manufacturing plugin requires four parts in any proposed schedule move. If one is missing, the proposal counts as not actionable and should not be offered. Its reference file, `reschedule-scope.md`, gives this example:

> "Run 4471 on cell B instead of cell A; cell B was running 4390's finishing pass, so this costs a changeover — call it 40 minutes on this tooling. That pushes 4402 to second shift, where it still makes its date; 4390 now misses by one day."

**Part 1, the move.** Job 4471 goes from cell A to cell B. The changeover, meaning the switch from what the receiving cell was running before, is named and priced at 40 minutes. A move that seems free only because nobody mentioned the changeover is not a checked move. When the cost genuinely can't be estimated, the proposal has to say so.

**Part 2, what it displaces.** Every pushed job needs a stated landing place. Job 4402 lands on second shift and still makes its date.

**Part 3, what still misses.** Job 4390 is one day late. The file warns that "a proposal that claims nothing misses is the one to distrust most."

**Part 4, what was and was not checked.** The file's sample wording is:

> "Checked: due dates on the three affected jobs, and cell B's routing for 4471. Not checked: whether cell B has the fixture, whether second shift has a certified operator for 4402, and material availability. Worth confirming those before committing."

Tracing due dates without tooling availability, operator certification or material on hand is a partial check. Declaring the gaps lets a scheduler accept or reject without rebuilding the analysis, while a bare proposal gets over-trusted or ignored.